The resource check and the scope check limit what a Claude Managed Agents workload authorization grant (an agent-identity JWT, in beta by request) can unlock. For the first, the authorization server confirms that the `resource` parameter names an MCP server that this customer is allowed to use. For the second, it confirms that the caller is allowed the scopes in the `scope` parameter. When the request has no `scope`, the server applies the same test to its default scope.